**Which command in the Commercial Legal plugin actually checks a contract?**

Use `/review`. In Claude Cowork, this skill from the Commercial Legal plugin reviews a vendor agreement, an NDA or a SaaS subscription against your playbook, the set of contract positions your team has adopted. For NDAs you don't have to design a rating scheme first, because `/review` is already structured to screen the NDA and sort it green, yellow or red. That sorting splits standard paper from the exceptions, so routine NDAs can be separated from the ones counsel needs to see. The skill ships as a starting point, and you can customize it with your own practices.